**We spin up a new workspace for every project. I ticked all the current ones under Selected, so new ones get traced too, yes?**

They won't be. On a Claude API telemetry destination, which receives OpenTelemetry spans from the workspaces it covers, **Selected** means only the workspaces you picked. A project workspace created next week falls outside that list.

Two other **Workspaces** options do include workspaces created later. **All** covers every workspace in the organization, the Default Workspace included. **All except** behaves like All but drops the workspaces you choose, which suits a case where one or two should stay out. With Selected or All except, you pick the workspaces in the search box that appears under the options.